**My agent loop's history keeps growing. How do I make the TypeScript tool runner summarize once it passes 100k tokens?**

In the Anthropic TypeScript SDK, call `runner.compactBeforeNextTurn()`, and the tool runner compacts the conversation for you, meaning it replaces the message history with a summary. The feature needs the `compact-2026-09-04` beta, and the runner does not add that beta itself, so list it in `betas`. A token threshold inside the loop is the typical pattern:

```ts
const runner = anthropic.beta.messages.toolRunner({
  model: 'claude-sonnet-5-6',
  max_tokens: 1000,
  betas: ['compact-2026-09-04'],
  messages: [{ role: 'user', content: 'Find every page that mentions rate limits.' }],
  tools: [searchDocsTool],
});

for await (const message of runner) {
  if (message.usage.input_tokens > 100_000) {
    runner.compactBeforeNextTurn();
  }
}
```

Here `searchDocsTool` stands for any runnable tool you have defined.